**The switch for running Claude Science locally isn't showing up for me, and on my coworker's machine it's gray and won't click. Now what?**

You're both after **Let Claude Science run code on this computer**, a switch in the Claude desktop app under **Your computer**. It's found in **Science** in the sidebar, or in **Settings > Capabilities** when the sidebar doesn't show **Science**.

Since yours is missing, update the app first.

For your coworker's grayed-out switch, or if yours is still missing after the update, go through a chat instead. Ask for an analysis in a Claude Science chat, then find the menu at the top that shows **Cloud computer** or your computer's name. Pick your computer from that menu.